A platform engineer at a video-game studio holds one Claude API key that is scoped to the whole organization. She wants a command for the dialogue-writing tool to target one particular workspace. In the `ant` CLI, the global flag `--workspace-id` does this: it takes a workspace ID, which looks like `wrkspc_...`, and sends it as the `anthropic-workspace-id` header.

```bash
ant models list --workspace-id wrkspc_...
```

Setting the `ANTHROPIC_WORKSPACE_ID` environment variable has the same effect as the flag, which saves her from retyping the ID. One distinction matters when she switches to administrative work. Admin API commands define their own `--workspace-id`, and on those commands the value names the workspace that the command manages.